**Does the successful SSO login event say how the user authenticated? I'm writing a type definition and need the possible values.**

Yes, through `auth_method`. On the `sso_login_succeeded` activity in the Claude Compliance API feed (`GET /v1/compliance/activities`), which records a user successfully signing in with SSO, this field gives the method the user authenticated with. Its values are `"sso"` and `"unspecified"`. Make the property both optional and nullable in your type: it can be `null`, and it may be missing from activities recorded before the field was introduced. Those older records are still successful SSO sign-ins, as their `type` shows, so don't discard them for lacking `auth_method`.